The `matter-workspace` skill in the litigation-legal plugin of Anthropic's claude-for-legal repository lists four things it does not do:

- Run a conflicts check. That is the practitioner's or firm's job, and intake captures what the user declares.
- Enforce retention. Closing archives a matter without deleting it, and retention policy is out of scope.
- Auto-route outputs. It tells the substantive skill which folder is active, not what to put in it.
- Decide whether cross-matter access is appropriate. It reads the `Cross-matter context:` flag and obeys.